Claude Startups, Anthropic's program for founders building on Claude, was created in response to problems that Anthropic described in its October 6, 2026 announcement. When anyone can build quickly, Anthropic says, it is harder to know what will set a product apart, especially as the underlying models keep improving. Founders also have to cover the costs of getting started, and the right tools are hard to find and set up quickly. Anthropic argues that time with the people building the models can help founders learn where the models are heading, decide where to differentiate, and work through these challenges early.